Someone with no regular attorney who needs one is advised, during setup of the regulatory-legal plugin, to begin with a professional regulator's referral service, many of which offer free or low-cost first consultations. In England & Wales that means the SRA/Bar Standards Board; in the US, the state bar; in Scotland, Northern Ireland, Ireland, Canada and Australia, the Law Society; elsewhere, the jurisdiction's equivalent. Individuals can also try legal aid organizations, and small businesses can try local law school clinics or, in the US, SCORE mentors. This guidance is in the cold-start-interview skill in anthropics/claude-for-legal.